**"Is it just making this up?"**

A history teacher, Tomasz, gives his students a study assistant that sends Claude a PDF of primary sources along with each question, using Claude on Google Cloud's Vertex AI. The students assume the answers come from whatever the model memorized in training. They have no means of checking a claim, and they don't realize the assistant is reading the packet he chose.

That is the normal experience when citations are off: responses look as if they come from memory, and users can neither verify them nor tell that specific provided documents lie behind them. Claude's citations feature solves this by showing the exact source material used for each part of a response. Tomasz adds a `title` and `"citations": { "enabled": True }` to the document block in his Python request, and each part of an answer can then be traced to text in the packet.